New hires at a ferry operator get a checklist of risky infrastructure edits, and the developer writing it wants the entries for Claude's crew-scheduling Slack channel to be complete.

For Claude Tag, a beta API for Claude Enterprise organizations only, the channel is an `anthropic_beta_claude_tag_slack_channel` resource in the Anthropic Terraform provider. Three edits belong on the list because each one destroys that resource: a `terraform destroy` run, removal of the resource block from the configuration, and any change to `slack`, the argument holding Slack's workspace and channel IDs.

The third is easy to miss because it looks like an ordinary update. In all three cases the channel leaves Claude Tag, its sessions and memory go with it, and nothing brings them back. The plan fails while `deletion_protection` is `true`, which is the default.